# How to set up VS Code's integrated terminal for Claude Code on macOS

These steps make Shift+Enter and the Option-key shortcuts of the Claude Code CLI work in VS Code's terminal on a Mac.

**1. Run `/terminal-setup` once.** Start Claude Code directly in the VS Code terminal, outside tmux or screen, because the command has to write to the host terminal's configuration. It adds a Shift+Enter keybinding so that the key combination inserts a newline. The same one-time command serves Cursor, Devin Desktop, Zed, and Alacritty before 0.16.

**2. Read the result.** A first run prints a confirmation such as `Installed VSCode terminal Shift+Enter key binding`. Bindings that already exist stay as they are, so a message such as `VSCode terminal Shift+Enter key binding already configured` tells you that no change was made.

**3. Know which editor settings moved.** In VS Code, Cursor, and Devin Desktop, the command also sets `terminal.integrated.gpuAcceleration` to `"off"`, which prevents garbled text in the integrated terminal. It sets `terminal.integrated.mouseWheelScrollSensitivity` as well, for smoother scrolling in Claude Code's fullscreen mode.

**4. Turn on Option as a modifier.** Shortcuts such as Option+P, which switches models, do nothing until the terminal sends Option as Meta, the historical Unix name for the Option or Alt key. Add this to your VS Code settings:

```json
{
  "terminal.integrated.macOptionIsMeta": true
}
```

**To reverse the GPU acceleration change later,** restore the value below and then reload the editor window:

```json
{
  "terminal.integrated.gpuAcceleration": "auto"
}
```